**Upgrade briefing: moving a structured-outputs service from Claude Opus 4.5 to Claude Opus 5.6**

Our ticket-routing service relies on structured outputs, the Claude API features that hold a reply (`output_config.format`) or a tool's inputs (`strict: true`) to a JSON schema. Here is what the move to Claude Opus 5.6 involves.

*Support along the way.* The feature is available at both ends and at the Opus versions in between. Claude Opus 5.6, 5.5, 5 and 4.8 support it, and so do the earlier Claude Opus 4.7, 4.6 and 4.5. A staged rollout through any of these keeps schema-bound responses.

*Schema vocabulary.* Claude Opus 5.6, like Claude Sonnet 5.6, returns a 400 when a schema contains a keyword that is not part of JSON Schema. OpenAPI's `nullable` is one example and a custom `x-order` is another. This property definition would make the request fail:

```json
{"type": "string", "description": "Queue name", "x-order": 2}
```

Search the schemas for such keywords before switching traffic, and look there first if 400s appear afterward.

*Tool count.* A single request to Claude Opus 5.6 or Claude Sonnet 5.6 can carry up to 256 strict tools. Count the tools marked `strict: true` in our largest request and confirm the number fits.

*If we later evaluate other model families.* Claude Fable 5, 5.1 and 5.2 and Claude Mythos 5, 5.1 and 5.2 support structured outputs, with one exception: in a CMEK organization, neither strict tool use nor JSON outputs is available for Fable or Mythos models. A deployment in that situation would omit `strict` and `output_config.format` and validate the output in code.